Claude Cowork's value "scales with the number of systems you connect it to," according to Jackie Vullinghs, a Partner at the venture capital firm Airtree. In a customer Q&A with Anthropic, Vullinghs described building a personal CRM (customer relationship management system) with Claude Code and connecting it to Cowork, which gives Claude access to local files and lets it complete tasks autonomously.